**Paying for a full rewrite twice in a row**

Two consecutive full rewrites of a 101,000-token prompt occurred for one kind of edit in a Claude Messages API test that Anthropic ran on October 20, 2026, covering Claude Haiku 5.5, Claude Sonnet 5.5, Claude Opus 5.5, and Claude Fable 5.1. Other edits did not repeat their cache writes: once text was added to the system prompt's end, a system message was sent mid-conversation, or top-level effort was changed, the follow-up request read the updated prefix. The edit that rewrote the whole prompt again was a new status line at the system prompt's front.